A networking team's Terraform files never refer to any Anthropic resource; they only read values that the platform team publishes from its own setup. The team's lead assumes that changes in the Anthropic Terraform provider cannot reach them.

REVIEW.md in the anthropics/terraform-provider-anthropic repository says otherwise. Terraform keeps every value the old provider returned in the state file. Root outputs read those stored values, and so do the `terraform_remote_state` consumers behind those outputs. A renamed or retyped attribute therefore breaks configurations that never mention the resource, which is exactly the networking team's position.

For someone reviewing a pull request, this widens the group of affected users beyond those who declare the resource. REVIEW.md counts the effect within the breaking class "existing state no longer reads, or reads as something else".